Because the quirks of local courts change over time, knowing which state a law school clinic is in does not settle every jurisdictional detail. The legal-clinic plugin in Anthropic's claude-for-legal repository learns the state during setup, yet students are still expected to compare jurisdiction-specific points with the local rules currently in force. They are taught this habit during onboarding by the plugin's `/ramp` skill.